**Two code execution questions, two fields**

Whether a model can use the code execution tool and whether the code it runs there can call other tools in the request are separate questions, and the Claude API's beta `GET /v1/models` response answers them separately. The first answer is in `capabilities.server_tools.code_execution`. The second matters for programmatic tool calling and for dynamic filtering in web search and web fetch, and it appears in the similarly named top-level entry `capabilities.code_execution`.